**Grading RAG answers with a model as judge**

Retrieval augmented generation (RAG) lets Claude answer from a knowledge base. An end-to-end evaluation checks whether the final answer of such a system is right. The Claude Cookbook RAG guide, published July 2, 2024, gave this job to a judge model. Its recorded run used Claude 3 Haiku to generate answers and Claude 3.5 Sonnet to judge them.

For each question, the judge compared two texts: the Generated Answer, produced by the RAG system, and the Correct Answer, which served as the reference. It wrote its reasoning inside `<explanation>` tags and then gave a verdict of true or false inside `<is_correct>` tags:

```
<content>
<explanation>The Generated Answer is incorrect because ...</explanation>
<is_correct>false</is_correct>
</content>
```

Claude 3.5 Sonnet graded substance, not surface form. An answer passed when it used other words, arranged its content in another format, or added detail, on two conditions: the critical information had to be present, and nothing could contradict the Correct Answer.

Being partly right was not enough. The judge returned false when an answer left out a critical item or put a different item in its place. In one case, the reference named "index" and "delta" as the required fields, with the type and text nested inside "delta". The Generated Answer listed "type" and "text" as the required fields. The judge acknowledged that text content and a type were needed, yet it rejected the answer for missing "index" and for misunderstanding the nesting.